Reducing the number of people who need the keys to everything, and keeping work from waiting on the handful who hold those keys, are the two aims Anthropic states for a Claude Enterprise feature. Both follow from letting a member have access to one administrative area, for example billing, without becoming an Owner. The feature Anthropic describes this way is admin permissions within custom roles on Enterprise plans.